Anthropic's guide "Deploying Claude across your organization" describes how the teams it covers changed their work with Claude Cowork. According to the guide, they did not transform how they work in a single step. Each team took one step and then kept going. The observation appears in the chapter "Leveling up with Claude Cowork," which also refers to adoption as a ladder with a next rung to reach.